`crossSessionInbound: 'accept'` in `settings` lifts a restriction that version 0.3.349 of the Claude Agent SDK for TypeScript introduced. That release changed sessions that have `CLAUDE_CONFIG_DIR` set and a `settingSources` list without `'user'` to refuse messages from another config directory's sessions. Such a session takes those messages only with this setting:

```typescript
settings: { crossSessionInbound: 'accept' }
```